**Where the refusal fallback middleware belongs in the client's chain**

Position matters for the beta client-side refusal fallback middleware, the Claude SDK component that resends refused requests to fallback models. Its retries travel only through middleware registered after it, so anything registered earlier never handles a retry. Register it on the client, which lets it receive the request before a cloud platform's client rewrites that request.